Switching from a dream call to a session call in Claude Managed Agents changes the beta header from `dreaming-2026-04-21` to `managed-agents-2026-04-01`, and memory store calls use a third, `agent-memory-2026-07-22`. The Python code below retrieves a dream (a research preview job that reorganizes a memory store) and then starts a session with its output store, without naming any header:

```python
dream = client.beta.dreams.retrieve(dream.id)

session = client.beta.sessions.create(
    agent=agent_id,
    environment_id=environment_id,
    resources=[
        {"type": "memory_store", "memory_store_id": output_store_id},
    ],
)
```

Here `output_store_id` is the store ID taken from the dream's `outputs`. Header selection on each call is handled by the SDK.